A news publisher's platform engineer has four secrets to hand over so that Claude can reach internal services from Slack: an analytics token, a login for an old archive server, a Google Cloud key file, and a private key for a partner's token flow. They clearly aren't interchangeable.

Each becomes a credential in a Claude Tag Bundle, added through the Claude Tag API (beta, Claude Enterprise organizations only). The secret in hand decides the credential's type:

| What you have | Type |
| --- | --- |
| An API key or token to send in an HTTP header | `bearer` |
| A username and password | `basic` |
| The key file of a Google Cloud service account | `gcp_service_account_key` |
| A private key for the OAuth 2.0 JSON Web Token (JWT) bearer flow | `oauth2_jwt_bearer` |

The analytics token is `bearer`, the archive login is `basic`, the key file is `gcp_service_account_key`, and the partner key is `oauth2_jwt_bearer`.